A text block in a Claude Compliance API local session transcript is not always the complete original. Text over the server's fixed bound of approximately 1 MiB per string is cut, and no request parameter lifts that bound. Short blocks can be affected too: citations or other ancillary content may have been dropped, the block may replace a non-text block that is not shown, or it may be a server-inserted explanation in square brackets. The "Retrieve local session messages" endpoint signals all four situations by setting the `text` block's `truncated` field to true.